**Our runbook lists Claude API failures by HTTP number, but stack traces show class names. Can someone map them? We run Python, TypeScript, and C#.**

For these seven statuses, the Python and TypeScript SDKs share a class name, and C# wraps the same words in `Anthropic…Exception`:

| Status | Python / TypeScript | C# |
| --- | --- | --- |
| 400 | `BadRequestError` | `AnthropicBadRequestException` |
| 404 | `NotFoundError` | `AnthropicNotFoundException` |
| 409 | `ConflictError` | `AnthropicConflictException` |
| 413 | `ContentTooLargeError` | `AnthropicContentTooLargeException` |
| 429 | `RateLimitError` | `AnthropicRateLimitException` |
| 504 | `GatewayTimeoutError` | `AnthropicGatewayTimeoutException` |
| 529 | `OverloadedError` | `AnthropicOverloadedException` |

Watch 413: the API's error type is `request_too_large`, yet the classes say "ContentTooLarge". Python's classes are in the `anthropic` package, TypeScript's are properties of `Anthropic`, and C#'s are in `Anthropic.Exceptions`.